**Q: Claude walked me through the privacy policy, but I still can't picture where my uploaded files end up. Can it show that visually?**

It can. Stay in the same chat where Claude has already read the privacy policy and ask for a diagram of where your material goes:

```
Make me a diagram of what happens to something I upload, according to this document.
```

"This document" refers to the policy you gave Claude earlier in that conversation, which is why the request belongs in the same chat. For Team and Enterprise plans, the document should be the one your administrator says applies: Anthropic's Commercial Terms and Data Processing Addendum, or your institution's own agreement. If Claude's answers make you want to change a setting, follow its instructions to do so.